To have Claude run inside your CI pipeline when a repository event occurs, use Claude Code's GitHub Actions integration. Claude Code has a second way to react to repository events, a cloud scheduled task with a GitHub trigger, which is in research preview and was earlier called a routine. Such a task runs on Anthropic-managed cloud infrastructure or a self-hosted environment, while the GitHub Actions route puts Claude in the CI pipeline itself.